# Review notes on a draft Claude Tag recovery runbook

An IT team drafted a runbook for restoring Claude Tag, the `@Claude` app in Slack. The reviewer flagged five lines.

> "Uninstall the Claude app, then install it fresh."

Remove the uninstall. In a workspace that lost its authorization, the app gets reinstalled over the existing install, since uninstalling deletes the workspace's Claude data. On Slack Enterprise Grid, installing over the top is also what preserves existing settings.

> "Any team member can reinstall."

For a single workspace this is a Slack workspace admin's job: open https://claude.com/claude-for-slack, select **Add to Slack**, and approve the consent screen. Add a caution that Slack may show **Unapproved permissions requested** rather than finishing.

> "For a Grid-wide outage, start from the organization-level admin page."

The install option isn't there. A Slack org owner or org admin signs into one of the Grid's workspaces, opens the same Claude for Slack page, selects **Add to Slack**, and picks **Install to entire organization**.

> "Always pair again after the Grid reinstall."

The pairing with the Claude organization survives the reinstall. A normal reply to an `@Claude` mention ends the job; redo the pairing only if the reply says the workspace isn't set up.

> "If Grid DMs never respond, redeem the `workspace_` code."

That is the wrong code. The fix is to pair the whole Grid: a Grid Org Owner or Org Admin sends `@Claude connect`, receives two codes, and the one starting with `enterprise_` is redeemed in the pairing step.